**SDK reference note: scripting an Enterprise Frontier Safeguards workspace with the Admin API**

Three fields matter when the Admin API creates a Claude Platform workspace that has Enterprise Frontier Safeguards (EFS) on. Their spelling differs in the Java, PHP, C# and Go SDKs.

| Admin API field | Java | PHP | C#, Go |
| --- | --- | --- | --- |
| `safeguards_storage` | `safeguardsStorage` | `safeguardsStorage` | `SafeguardsStorage` |
| `transcripts_storage` | `transcriptsStorage` | `transcriptsStorage` | `TranscriptsStorage` |
| `external_key_id` | `externalKeyId` | `externalKeyID` | `ExternalKeyID` |

Java and PHP match on the two storage names and differ on the key: Java ends in `Id`, PHP in `ID`.

**Values.** Point both storage fields at one bucket. When they name different buckets, Transcripts (readable copies of prompts and responses) and Safety Cases might not arrive. Set `external_key_id` only if you use a customer-managed key.

**Check the inputs first.** A key attachment is permanent. Once your bucket is attached, no other Anthropic organization can use it for customer-owned storage. A script that might run with the wrong key or bucket deserves a manual review of those values.

**When to leave the script.** Use the Claude Console to create the workspace in these two situations:

- You need Anthropic's approval of a user profile for your whole application. The Console can request that approval, so start there.
- The request comes back with `baa_confirmation_required`. Have the script report this code and hand the task to an Organization Admin, who creates the workspace in the Console.